**How much to write about each tool**

A one-line summary such as "Find rooms that are available for one hour and seat enough people." leaves Claude guessing about when the tool applies and what it leaves out. Adding sentences on use and limits brings an MCP tool's description up to a more useful length. Three or four sentences is the minimum per description that Anthropic recommends in its guide to defining tools.